Tomasz Simmons manages a garden center and went hunting through his settings for a switch that would make Claude draw charts. In its March 12, 2026 announcement of the beta, Anthropic said the in-line visualization feature "will be on by default," so there was nothing for him to enable. Visuals arrive in one of two ways. Claude decides for itself when to build a visual for something, or the user asks directly. Anthropic's sample requests are "draw this as a diagram" and "visualize how this might change over time". To see how his seasonal plant sales might shift, Tomasz can type the second phrase into the chat.